**What's the catch with async compaction?**

*Summarizing while the chat continues sounds like a free upgrade over waiting. What am I giving up on the Claude API?*

Two kinds of capacity need planning. The first is rate limits: the compaction request counts against them like any other request, and while it runs your application has two requests open at once, the summary and the current turn.

The second is context space. Nothing shrinks until you swap the summary block in, so the conversation keeps growing on its full history. Start the compaction request while the context window still has room for the turns that will arrive meanwhile, not when it is nearly full. Background compaction is also still in beta on select models and requires the `compact-2026-09-04` header.